`ChatBot(st.session_state)` hands the Streamlit session state to the bot in Anthropic's Python example of a Claude support agent. The resulting object, `chatbot`, supplies each reply through `process_user_input`. A spinner is on screen during the wait, and the reply then fills an `st.empty()` placeholder.

```python
chatbot = ChatBot(st.session_state)

if user_msg := st.chat_input("Type your message here..."):
    st.chat_message("user").markdown(user_msg)

    with st.chat_message("assistant"):
        with st.spinner("Eva is thinking..."):
            response_placeholder = st.empty()
            full_response = chatbot.process_user_input(user_msg)
            response_placeholder.markdown(full_response)
```